# Release checklist for plugin, skill, hook and tool authors: Claude Code 2.1.346

People who extend Claude Code have five behaviors to confirm against version 2.1.346.

- [ ] **Plugins with a `bin/` folder.** Files there used to draw a warning from `claude plugin validate`. They are now reported as a note, which means that validation with `--strict` no longer fails because of them.

- [ ] **Plugins that save options or secrets.** When these may not have been deleted, users see a warning in `claude plugin uninstall` and in `/plugin`, together with what to do next.

- [ ] **Skills and custom commands that run a shell command to build their prompt.** A prompt that can't be built, as when that shell command fails, now makes `claude -p` exit with status 1. The former status was 0. The change applies to text and JSON output.

- [ ] **Hook scripts.** Hooks can run scripts that the user has set up. Auto mode now checks Claude's edits to the scripts that `PreToolUse` and `PermissionRequest` hooks run. Those are the two hook types that Anthropic's changelog names for this check.

- [ ] **MCP tools that run in the background.** An MCP tool is one supplied to Claude by an MCP server. If a background tool's result exceeds 50,000 characters, Claude Code saves it to a file in order to use less context. The tool can raise that threshold with `anthropic/maxResultSizeChars`.

The `bin/` change removes a failure under `--strict`, while the `claude -p` change reports a failure status in a case that previously returned 0.